`kubectl logs` against the dispatcher, filtered twice with `grep`, lists the deleted or restore-lost sessions whose `/workspace` volumes may be permanently removed when self-hosted Claude Managed Agents on Kubernetes is upgraded from 0.16.0 or earlier:

```bash
kubectl -n cma logs deployment/cma-dispatcher --since=6m \
 | grep "could not check the claim's session" | grep "403 Forbidden"
```

Run it for every environment while the old release is up, substituting that environment's namespace for `cma`. Read each session from the text after `session_id`. The lines appear every 5 minutes, so a missing session means waiting and trying again.